# Troubleshooting Claude Tag transcripts in the Compliance API

Claude Enterprise organizations retrieve Claude Tag sessions, which are tied to Slack channels, through the Compliance API's remote session endpoints.

## A `user` message reads like bot output

Check for a `delivery` object on the message. Other bots' Slack posts and messages from other Claude sessions can reach a Claude Tag session outside a person's turn, and most of them are returned with `role` set to `user` plus that object. It tells you how the message arrived and, if the sender was recorded, who sent it.

## The message has no `delivery` object but still looks automated

A missing `delivery` object is not evidence of a human author. An app posting through a person's Slack account can produce a `user` message, and Claude's answers from that person's own session can show up the same way.

## A Slack post is missing from the transcript

Not every Slack post reaches Claude, so a Claude Tag transcript is not a full record of the channel. If you need every post, keep your Slack history.

## Transcripts for a channel have disappeared

Age is not the default cause, since Claude Tag transcripts have no default retention period. Check whether any of these happened:

1. Someone removed the channel from Claude Tag. This deletes transcripts apart from what a channel removal leaves.
2. Someone deleted the channel in Slack.
3. The Slack workspace or Enterprise Grid was disconnected.
4. The Slack app was uninstalled from a workspace.

One similar action can be ruled out: removing the organization-wide installation from an Enterprise Grid does not delete the transcripts. Before a planned channel removal or workspace disconnection, export any transcript you have to keep.